Ravi, a corporate counsel, completed setup of the corporate-legal plugin some time ago. He now finds no profile in the plugin's config folder and fears that he must answer every question again.

The plugin's cold-start-interview skill, in Anthropic's claude-for-legal GitHub repository, includes a migration step for this case. It concerns a CLAUDE.md practice profile stored at the old cache path:

```
~/.claude/plugins/cache/claude-for-legal/corporate-legal/*/CLAUDE.md
```

If a populated file exists there, meaning one with no `[PLACEHOLDER]` markers, and none exists at the config path, Claude is told to copy it to the config path and tell the user what was migrated. The config path is:

```
~/.claude/plugins/config/claude-for-legal/corporate-legal/CLAUDE.md
```

Provided Ravi's completed profile is still in the cache location, running `/corporate-legal:cold-start-interview` brings it forward.